**`upstream.allowed_ips`, `log_level` and `upstream.tls`**

`upstream.allowed_ips`, `log_level` and `upstream.tls` are commonly adjusted proxy fields for a Claude Platform MCP tunnel (research preview) installed with Anthropic's Helm chart. They are written beneath `gateway.config` in the Helm values, for example `gateway.config.log_level`, and fields placed there pass through to the proxy configuration file. Three fields are exceptions: the chart always sets `listen_addr`, `tls.cert_file` and `tls.key_file` itself, so values given for them in `gateway.config` are ineffective.